**Comparing seven marketing skills in Anthropic's Small Business plugin**

The connector map in Anthropic's Small Business plugin records three things for each skill: the connectors (linked outside tools) required for its connected path, the optional ones, and a fallback for an owner with nothing connected.

| Skill | Required | Optional | Fallback |
|---|---|---|---|
| `growth-pulse` | HubSpot plus one revenue source | Mailchimp, PayPal, Shopify, Square, Stripe, TikTok Ads | CSV exports |
| `content-strategy` | QuickBooks or PayPal | Shopify, Square | sales CSV |
| `social-content-engine` | Canva | HubSpot, Mailchimp, Notion, Shopify, Trello | calendar, copy and briefs for manual posting |
| `canva-creator` | Canva and HubSpot | Shopify, Square | brief in; calendar, copy and asset briefs out for manual design and posting |
| `review-reputation` | a CRM, a payments connector (PayPal, Square, or Stripe), or a storefront (Shopify or Square) | Gmail or Microsoft 365, Zoho Desk | pasted or exported reviews plus the web |
| `ad-manager` | TikTok Ads (native); other ad platforms through a Zapier connection | Canva | CSV performance exports |
| `seo-ai-visibility` | none | Shopify, Wix | crawls any public site |

Several differences stand out. The two Canva skills diverge over HubSpot, which is optional for `social-content-engine` and required for `canva-creator`. When Shopify or Square is connected, `canva-creator` reads product photos and prices from the store before it asks the owner for them.

`seo-ai-visibility` is the only skill in the table with no requirement, because it is web-native. For `ad-manager`, the Zapier connection to platforms other than TikTok Ads is made with the plugin's `build-connector` skill, and the map calls the CSV fallback "the common path today."